A fund administrator's operations lead has a batch of investor statements due out on Friday. She wants each investor's balance checked against the fund's own numbers before anything is sent.

Anthropic's GitHub repository anthropics/financial-services has a skill for this job: nav-tieout, part of the statement-auditor agent plugin, at `plugins/agent-plugins/statement-auditor/skills/nav-tieout/SKILL.md`. It ties an LP (limited partner) statement to the fund's NAV (net asset value) pack. The skill has Claude recompute the LP's capital account from the NAV components and flag any line that doesn't agree. Its description sets the timing: "Use before LP statements are distributed." The operations lead would therefore run it on the generated statements ahead of Friday. According to the repository's README, its agents draft work for review by a qualified professional, so the flags still go to a person.